**Q: Format of a StockPilot low-stock Slack message?**

The notify-templates skill in the StockPilot workshop (anthropics/cwc-workshops) defines it as three lines:

```
:warning: *Low stock* — {{sku}} ({{product_name}})
On hand: {{on_hand}} · Reorder point: {{reorder_point}} · Days of cover: {{days_cover}}
{{action_line}}
```

Line one identifies the item by SKU (stock-keeping unit) and product name. Line two reports the on-hand quantity, the reorder point and the days of cover. The last line, `action_line`, takes one of two forms. One is `PO {{po_id}} placed for {{qty}} units (ETA {{eta}})`, which reports a purchase order with its quantity and expected arrival. The other is `Awaiting review — {{reason}}`, which says why the item is waiting for review.